**Troubleshooting the evaluations in the Claude Cookbook RAG guide**

This entry covers the evaluation suite in Anthropic's Claude Cookbook guide on Retrieval Augmented Generation (RAG), published July 2, 2024. RAG is the technique that lets Claude answer from your own knowledge base.

**The evaluation is taking a long time.** Long runs are expected. The evals are built to mirror a production evaluation system and can take a while.

**Requests are hitting rate limits.** Running the evaluations in full may reach rate limits, and whether it does depends on your usage tier.

**Token usage is higher than you want.** Consider skipping the full end-to-end eval. The suite measures the retrieval pipeline and end-to-end performance independently, as part of its aim to move past "vibes"-based evals, so they are two separate measurements.

**Your scores do not match the published ones.** Check which models you ran. The published figures came from a recorded run in which Claude 3 Haiku generated answers and Claude 3.5 Sonnet acted as judge, and different absolute values are expected on current models. In that run, the improved pipeline compared with basic RAG as follows:

- End-to-end accuracy reached 81%, up from 71%.
- Average Mean Reciprocal Rank (MRR) reached 0.87, up from 0.74.
- Average recall reached 0.69, up from 0.66.
- Average F1 score reached 0.54, up from 0.52.
- Average precision reached 0.44, up from 0.43.

A difference from these numbers on a newer model does not by itself show that something is broken.